The header `anthropic-beta: managed-agents-2026-04-01` opts a request in to the Claude Managed Agents beta, and scheduled deployments (agents that run on a recurring cron schedule) require it. Raw HTTP requests carry it explicitly:

```bash
-H "anthropic-beta: managed-agents-2026-04-01"
```

Code that goes through the SDK does not need that line. The SDK adds the header automatically for methods under `client.beta.deployments.*` and under `client.beta.deployment_runs.*`.